To better quantify the productivity gains and business benefits of its AI investments, one Claude for Work customer was changing its emphasis. Anthropic's customer story presents the change as forward-looking and sums it up as a move from "AI everywhere" to "AI impact." The customer making that shift was Canva, the design and collaboration platform whose employees use Claude across teams.